On his first week, a junior tester asks Claude to find an exploratory testing session in TestDino and change it. He does not know which project identifier to give and wonders what order things will happen in.

The testdino-sessions skill, from the TestDino plugin in anthropics/claude-plugins-community, gives Claude a preferred flow:

1. Call `health` if `projectId` is not known.
2. Use `list_sessions` to discover sessions.
3. Use `get_session` to inspect one session in detail.
4. Use `create_session` or `update_session` for session changes.

Since the tester has no `projectId`, the flow begins with `health`, which returns the `projectId` values usable in follow-up prompts. The first step is conditional: when the project is already known, the flow starts at `list_sessions`. His edit to an existing session comes last, through `update_session`.